**We're adding a "skip advice" button to our app on Claude Managed Agents. What should it send, and will the agent error out afterward?**

Send a `user.interrupt` event that carries the advisor thread's `session_thread_id`. That abandons only the running consultation, which is the `anthropic.advisor` thread the platform starts when the primary thread asks its advisor model for guidance. A session-level `user.interrupt` during a consultation is the broader action: it terminates the advisor thread and no advice is delivered.

The agent's turn doesn't fail over a lost consultation. In Managed Agents (beta), whether a consultation is interrupted or fails on its own, the agent sees a generic notice that it failed and continues. SDK spellings vary: `sessionThreadId` in Java, `sessionThreadID` in PHP, `SessionThreadID` in C# and Go. Amazon Bedrock has no advisor models.